**If the agent curls some random site with `$NOTION_API_KEY`, does that site get my key?**

*It's a Claude Managed Agents session with an `environment_variable` vault credential limited to `api.notion.com`.*

No. Inside the sandbox that variable holds only an opaque placeholder. The real secret replaces it at egress, the point where the request leaves the sandbox, and only for requests to the credential's allowed hosts:

```json
"networking": { "type": "limited", "allowed_hosts": ["api.notion.com"] }
```

A request to any other host gets no substitution. Even on an allowed host, the swap covers only request headers and the request body. A placeholder in the URL path is never replaced, so services that expect the secret in the path won't work this way. This credential type isn't yet supported on self-hosted sandboxes.